A new classic project in Claude Cowork can begin from nothing, from a Claude project that already exists, or from a folder on the user's computer. The matching options are "Start from scratch", which creates a new folder with instructions and files, "Import from project", and "Use an existing folder". All three appear after clicking "+" (or "New," where shown) under Projects in the left navigation panel. If Projects is missing there in the new look, it is found as the "Projects" tab of the library.